**Self-check: three Claude Code slash commands whose behavior depends on version**

Answer each question before reading the response. The command `claude --version` reports the installed version.

**1. A developer on 2.1.190 runs `/review` on a pull request. A colleague on 2.1.202 does the same. Do they get the same kind of review?**

They do not. Claude Code 2.1.186 (June 22, 2026) changed `/review <pr>` to use the same review engine as `/code-review medium`, and 2.1.190 falls after that change. Version 2.1.202 (July 6, 2026) reversed it, returning `/review <pr>` to a fast single-pass review. The colleague who wants the multi-agent review at a chosen effort level uses `/code-review <level> <pr#>`.

**2. A user ran `/clear` and wants the previous conversation back. Which command helps, and from which version?**

The command is `/rewind`. Support for resuming a conversation from before `/clear` was run arrived in 2.1.191 (June 24, 2026). A user on 2.1.190, released the same day, would need to upgrade to have the feature.

**3. A repository owner wants the GitHub App but no GitHub Actions workflow. Can `/install-github-app` do that?**

Yes, from 2.1.187 (June 23, 2026). That release made the workflow setup optional, so the owner installs just the App and skips both the workflow step and the secret step.

**4. Put the changes in date order.**

The `/review` engine change came first (June 22), followed by the optional GitHub Actions setup (June 23), the `/rewind` addition (June 24) and the `/review` reversal (July 6).